# Briefing: the complete example in the mcp-builder SDK v2 guide

**What it is.** The mcp-builder skill in the anthropics/skills GitHub repository includes a Node/TypeScript MCP Server Implementation Guide for v2 of the Model Context Protocol (MCP) TypeScript SDK. Its complete example is one file containing two sample tools, and it serves both transports, stdio and Streamable HTTP.

**The two tools.** `example_get_user` illustrates an `outputSchema`, a declared shape for a tool's structured output. `example_search_users` illustrates the three patterns below.

**Two output formats.** The guide recommends a `response_format` argument so that the caller picks the format. A caller who does not choose gets Markdown, and JSON is the other option.

**Pagination.** List and search tools accept `limit` and `offset` and tell the caller where the following page starts. A page object contains `total`, `count`, `offset`, the items themselves and `has_more`. It contains `next_offset` only when further results exist.

**A size cap.** Responses are held under a `CHARACTER_LIMIT`, for which the guide suggests 25,000 characters as a good default, and the example file sets `const CHARACTER_LIMIT = 25_000;`. The length to test is that of the text that goes out, since pretty-printing and the page fields add to it and an intermediate value would not reflect them. The guide's loop cuts the item list in half and renders again while the text is over the limit and more than one item is left:

```typescript
while (users.length > 1 && result.text.length > CHARACTER_LIMIT) {
  users = users.slice(0, Math.ceil(users.length / 2));
  result = render(users);
}
```

Here `render(users)` produces the page and its text in whichever format the caller requested.